A skill that goes missing when a Claude Managed Agents session starts may be in the wrong place in the mounted GitHub repository. Grouping skills under an extra folder, as in `.claude/skills/tools/code-review/SKILL.md`, goes too deep. Dropping the file at `.claude/skills/SKILL.md` leaves it without its own directory. Using `skills/code-review/SKILL.md` puts it outside `.claude`. None of these fit the layout that repository skill discovery in the Managed Agents beta expects, which is `.claude/skills/<skill-name>/SKILL.md`.